A regional manager at a software firm oversees six people, each assigned to a different client. What one of them learns at a client site rarely reaches the others, and she wants a place where the whole group can discuss all their accounts together.

Epic, the healthcare technology company behind MyChart, offers an example. At Anthropic's "The Briefing: Enterprise Agents" event, Seth Hain, Epic's SVP of R&D, told Jonathan Dahlberg, head of Anthropic's applied AI team, about an Epic team working with customers on operationalizing access to care. That phrase means making sure patients get scheduled with the right specialist "right out of the gate." According to Hain, the team built a shared Claude project and used it to have conversations about what was happening across each of its customers.